# Threat model: which control stops which browser action

An approval callback is one control among several in the browser toolset, a beta class in the Claude Python and TypeScript SDKs. This model assumes a `confirm` callable that gates by member name. It defines `GATED = {"javascript_exec", "file_upload"}`, returns `True` for other members, and sends `f"Allow {name} on {where}?\n{detail}"` to a developer-written `ask_user()` function (`askUser()` in TypeScript) for the two gated ones.

| Threat | Does this `confirm` catch it? | Control that is needed |
|---|---|---|
| An approved script sends page content to an outside host | It prompts, but the script can reach any address the browser can | Egress rules limiting outbound connections to the task's hosts, in place before `javascript_exec` is enabled |
| `navigate` with a `javascript:` URL runs script in the current page | No, the call looks like any `navigate` and is approved | The driver must refuse `javascript:` URLs, for example with a URL policy that rejects them before `confirm` runs |
| A purchase, a sent message or accepted terms | No, these use `left_click` and `type` | Have `confirm` ask about those members too |
| The page differs from what the approver saw | No | None in `confirm`; treat it as a known limit |

The second row holds with `javascript_exec` disabled, so leaving that member off does not remove the threat.

The third row follows from how members are named. A click on "Place order" and a click on a menu are both `left_click`, and the name gives `confirm` no way to tell them apart.

The fourth row comes from timing. The callable returns `True` (`true`) to run a call or `False` (`false`) to refuse it, and its approval refers to the page in the latest state report. The page may have changed when the call executes.